**When a Claude gift turns into account credit**

Future invoices can be offset by a gift when the gifted plan sits below the plan the recipient already has. For a Claude Max subscriber on the web, the value of such a gift becomes account credit, and that credit goes toward upcoming invoices automatically. This conversion is what happens on redeeming a lower-tier Claude gift subscription while on Max.